Knowing whether a customer is still approved for Enterprise Frontier Safeguards (EFS) takes recurring polling by the platform that serves them. Events about status changes help the platform look sooner, yet some changes produce no event, which means events alone leave gaps. The dependable method is a scheduled job that fetches each customer's user profile and inspects its EFS entry, `programs.efs`, spelled `Programs.Efs` by C# and Go developers.